Maintaining speaker and sponsor records for an event in Salesforce is work Claude can take on: it can create those records and update them, tied to the events they belong to. Attendee and registration records come with a longer list of actions, namely creating, updating, looking up and managing them. Both sets of tools are part of Blackthorn Forge MCP, the MCP server from Blackthorn.